A help-desk product gives Claude the same long manual with every question. To get it cached ahead of time, the developer adds a request asking for no output at all to a nightly bulk job. That request returns a validation error.

The technique is cache pre-warming: sending `max_tokens: 0` to write a prompt cache entry before a follow-up request needs it. The Message Batches API, which processes many Messages API requests asynchronously on Claude Platform, doesn't support it. Every batched request must have `max_tokens` of at least `1`. The reason is timing: an ephemeral cache entry written during batch processing would likely expire before the follow-up request runs.

The developer removes the pre-warming request from the Message Batch and checks that every remaining request sets `max_tokens` to `1` or higher.